**Choosing an MCP integration pattern for a Claude Code plugin**

A plugin that uses tools from a Model Context Protocol (MCP) server can be organized in one of three ways, according to the mcp-integration skill in the plugin-dev plugin.

**Does the call need validation or preprocessing, with the user involved?** Use the Simple Tool Wrapper, in which a command calls MCP tools with user interaction. The command file pre-allows a single tool in its frontmatter, then gathers details, calls the tool and confirms the result:

```markdown
# Command: create-item.md
---
allowed-tools: ["mcp__plugin_name_server__create_item"]
---

Steps:
1. Gather item details from user
2. Use mcp__plugin_name_server__create_item
3. Confirm creation
```

**Is it a multi-step workflow that runs without user interaction?** Use the Autonomous Agent pattern, where an agent calls MCP tools on its own.

**Does the workflow span several services?** Use the Multi-Server Plugin pattern, which places multiple MCP servers in one configuration.

The skill's security and performance guidance adds further rules. Server URLs should always use secure connections, HTTPS or WSS rather than `http://`. The `allowed-tools` list should name only the necessary tools in full, not a wildcard like `mcp__plugin_api_server__*`.

Servers load lazily: not all of them connect at startup, a tool's first use triggers the connection, and pooling is automatic. Similar requests should be batched when possible:

```
# Good: Single query with filters
tasks = search_tasks(project="X", assignee="me", limit=50)

# Avoid: Many individual queries
for id in task_ids:
    task = get_task(id)
```